**`.claude/skills` in a mounted repository (Claude Managed Agents)**

`.claude/skills` is the folder of a repository in which Claude Managed Agents discovers skills. When a repository is mounted, meaning attached so that a session has it available, any skills in that folder are discovered. The timing is specific: discovery takes place at session start. Anthropic noted this behavior in its Claude Managed Agents update dated August 7, 2026.